# Decision guide: which Claude Code switch turns what off

Between versions 2.1.166 and 2.1.174, Claude Code added or extended several off switches. Each has a different target, so the choice depends on what you want gone.

**You suspect your own setup is causing a problem.** Start Claude Code with `--safe-mode`, or use `CLAUDE_CODE_SAFE_MODE`. Added in 2.1.169 for troubleshooting, it disables all customizations: CLAUDE.md, plugins, skills, hooks and MCP servers.

**You want the model to stop seeing bundled features.** Use the `disableBundledSkills` setting or the `CLAUDE_CODE_DISABLE_BUNDLED_SKILLS` environment variable, both from 2.1.169. They hide bundled skills, workflows and built-in slash commands from the model.

**You want no thinking from a model that thinks by default.** Set `MAX_THINKING_TOKENS=0`, pass `--thinking disabled`, or use the per-model thinking toggle. As of 2.1.166 these disable thinking on such models via the Claude API. Behavior on third-party providers did not change.

**You don't want stalled streams aborted on Vertex or Foundry.** Version 2.1.169 brought back a default idle timeout of 5 minutes there, so that a stalled stream aborts instead of hanging indefinitely. Set `API_FORCE_IDLE_TIMEOUT=0` to opt out of it.

**The mouse wheel accelerates in fullscreen mode and you want that stopped.** The `wheelScrollAccelerationEnabled` setting, added in 2.1.174, exists to disable mouse-wheel scroll acceleration in that mode.